**Skipped or executed: faulty tool calls during streamed tool running in Java**

One kind of faulty call never reaches your tool, and another kind does. When `max_tokens` truncates a tool call from Claude, the Anthropic Java SDK's tool runner, which executes tools for the application, skips that call while streaming. When the call carries invalid JSON, the runner executes it, which makes validation inside the tool necessary. An inventory lookup tool, for example, should confirm that its input is usable before acting. This behavior belongs to `toolRunner.streaming()`, which produces a `StreamResponse` per turn while still running the tools.